**Q: What does Commure use Claude for, and how much time does it claim to save?**

Commure uses Claude to automate clinical documentation at scale, according to its Chief Technology Officer, Dhruv Parthasarathy. His claim is that this saves clinicians millions of hours annually. The full quote on Anthropic's healthcare solutions page reads: "With Claude's suite of LLMs, we deliver the quality to automate clinical documentation at scale, saving clinicians millions of hours annually and returning their focus to patient care." LLMs are large language models. The time-saving figure is Commure's own, given as "millions of hours" a year.